**Q: If we pick "Block all desktop extensions" for Claude Desktop, the extensions on our allowlist still work, don't they? And where does that choice get recorded?**

They don't. The organization option "Block all desktop extensions" blocks every desktop extension, even those on the organization's desktop extension allowlist. It also hides the extension directory in members' Claude Desktop apps.

Choosing or clearing the option is recorded in the Compliance API as an update of type `claude_desktop_extensions_blocked`, inside a `ClaudeOrganizationSettingsUpdated` activity from `GET /v1/compliance/activities`. A `current_value` of true means the option is chosen, and false or null means it is not.

```json
{
  "type": "claude_desktop_extensions_blocked",
  "previous_value": false,
  "current_value": true
}
```

This entry shows the option being chosen for the organization.